**curl command for archiving a Workspace on the Claude API**

*Can somebody paste a working curl example? I have my API key and the Workspace ID in environment variables and I'm calling api.anthropic.com directly.*

Here is the request for the Claude API's Archive Workspace endpoint, with the ID in `$WORKSPACE_ID` and the key in `$ANTHROPIC_API_KEY`:

```bash
curl https://api.anthropic.com/v1/organizations/workspaces/$WORKSPACE_ID/archive \
    -X POST \
    -H 'Content-Length: 0' \
    -H 'anthropic-version: 2026-10-21' \
    -H "Authorization: Bearer $ANTHROPIC_API_KEY"
```

The POST carries no body, which is what `Content-Length: 0` declares. The key travels as a bearer token in the `Authorization` header, and `anthropic-version`, an optional header for this endpoint, is set to `2026-10-21`. On success you get HTTP 200 and the Workspace object.